The "Claude with Amazon Bedrock" course on Claude Academy contains eight quizzes in total. Seven of them close topic modules: working with the API, prompt evaluations, prompt engineering, tool use, Retrieval Augmented Generation, features of Claude and the Model Context Protocol. The eighth is a final assessment quiz at the end. The course also has a completion badge.